The feature eligibility table decides what legacy zero data retention (Legacy ZDR) covers on the Claude Messages and Token Counting APIs. Legacy ZDR is the arrangement under which Anthropic does not store prompts or responses at rest after returning the response, except to comply with law or combat misuse. It reaches those two endpoints only for features the table lists as eligible. A feature marked "No" is excluded even though it runs through `/v1/messages`; code execution is one such feature.